A terminal coding agent on Claude Fable 5.2 rewrites its system prompt whenever the user changes directory. Separately, a lossy conversion through the app's own message types alters old turns. Both cost it earlier reasoning on the Claude API.

Preserved thinking ties each `thinking` block to the system prompt, tools and messages before it, and the two problems get different treatment. The lossy conversion is an accidental edit, so it is removed. The directory update is deliberate, so it is converted to an append-only form: keep the original system prompt bytes and append a message stating the change, such as "Primary working directory: /repo/worktrees/x (was /repo)". On Claude Fable 5.2, a plain mid-conversation `role: "system"` message needs no beta. The principle behind such conversions: the transcript is the source of truth, and later information is added at the tail, never written into the head.